**I typed MCP's missing-client-capability and unsupported-version errors as plain `{code, message, data}` objects, same as `ParseError`. A reviewer says that's the wrong level. Who's right?**

Your reviewer. The Model Context Protocol (MCP) schema version 2026-07-28 defines `MissingRequiredClientCapabilityError` and `UnsupportedProtocolVersionError` as complete JSON-RPC error responses that inherit from `JSONRPCErrorResponse`, whereas `ParseError` extends the inner `Error` object. Both types have `jsonrpc: "2.0"`, an optional `id` of type `RequestId`, and an `error` field that holds the fixed code along with required structured `data`:

```ts
interface UnsupportedProtocolVersionError {
  jsonrpc: "2.0";
  id?: RequestId;
  error: Error & {
    code: -32022;
    data: { supported: string[]; requested: string };
  };
}
```

`MissingRequiredClientCapabilityError` has the same outer shape, with `code: -32021` and `data: { requiredCapabilities: ClientCapabilities }` inside `error`.